# How to build a 9am unread-mail digest in the email-agent demo

The email-agent demo in Anthropic's claude-agent-sdk-demos repository supports listeners, which are TypeScript files that export a `config` object and an async `handler` that runs when an event fires. These steps follow the example `agent/custom_scripts/listeners/daily-summary.ts`, which reports on unread mail each morning.

**1. Declare a time-based listener.** Set `event` to `"scheduled_time"`, so that the clock triggers the listener instead of an arriving message.

```typescript
import type { ListenerConfig, ListenerContext } from "../types";
import { EmailAPI } from "../../email-api";

export const config: ListenerConfig = {
  id: "daily_summary",
  name: "Daily Email Summary",
  description: "Shows a summary of unread emails every morning at 9am",
  enabled: true,
  event: "scheduled_time"
};
```

**2. Put the schedule in the scheduler.** `ListenerConfig` holds no cron field. Enter the cron expression `"0 9 * * *"` in the scheduler configuration to get the 9am run.

**3. Write the handler with the scheduled signature.** No email caused this run, so the first argument is `data: { timestamp: Date }` rather than an `Email`. The second argument is the `ListenerContext`, the object whose methods let a listener act.

**4. Fetch the mail yourself.** Create an `EmailAPI` instance and search with a Gmail query. The example caps the result at 100 messages.

```typescript
export async function handler(
  data: { timestamp: Date },
  context: ListenerContext
): Promise<void> {
  const api = new EmailAPI();
  const unread = await api.searchEmails({
    gmailQuery: "is:unread",
    limit: 100
  });

  await context.notify(`☀️ Good morning! You have ${unread.length} unread emails`);
}
```

**5. Extend the message.** The handler above sends only the total. The full example goes on to sort `unread` into categories and adds a line for each category that has mail in it before calling `context.notify`.